To connect Claude to SmartBear tools, the Claude marketplace on claude.com lists a plugin built for that purpose. The link between Claude and those tools runs through the SmartBear MCP server. The plugin carries the company's own name, SmartBear, and its marketplace page is at claude.com/marketplace/plugins/smartbear.